**Annotated timeline: one session of a code-migration agent on Claude Haiku 4.5**

The job is too large for one sitting, so the agent works over several sessions on the Claude API. The notes mark what the platform does and what the developer provides.

**Session start.** The agent reads a state artifact, a progress file written during the previous session. Multi-session agents should have such artifacts designed so that a fresh session recovers its context fast. The memory tool's multisession pattern is a concrete approach to copy.

**First request.** The API places a `<budget:token_budget>` tag in the system prompt, stating the total context window. It repeats this on every request. The tag is part of context awareness, the automatic tracking of remaining context that exists only on Claude Haiku 4.5 and Claude Sonnet 4.5. The developer's code sends no such tag.

**After a file-reading tool call.** A second injected tag updates the model:

```xml
<system_warning>Token usage: 35000/200000; 165000 remaining</system_warning>
```

It reports 35,000 of 200,000 tokens consumed and 165,000 still free. A fresh update arrives after each tool call, so Claude Haiku 4.5 can manage the task against real remaining space.

**Mid-session.** File contents returned many calls ago still count toward the window. The tags report that usage, and reclaiming it is a separate matter. Context editing has a strategy for this pattern, tool result clearing, which clears old tool results in agentic workflows.

**Session end.** The agent updates the progress file with finished and pending modules, ready for the next start.